# Lecture notes: one status code, two causes

Delete project, an endpoint of the Compliance API for Claude Enterprise organizations, can answer 409 for either kind of project. The `is_coordinated` field tells a client which kind it holds, and therefore which remedy applies.

## `is_coordinated` is `false`: a classic project

A classic project bundles chats, and attached chats prevent its deletion. The error has type `invalid_request_error`, and its message quotes the project ID:

```json
{
  "error": {
    "type": "invalid_request_error",
    "message": "The \"claude_proj_01KGp4eZNug9ri4kE35RSppq\" project cannot be deleted as it has chats attached to it. Delete or detach all chats, and try deleting the project again."
  }
}
```

The remedy has four parts. User IDs come from List organization users, because the `project_ids[]` filter works only with one or more `user_ids[]` values. The chats come from `GET /v1/compliance/apps/chats?user_ids[]={user_id}&project_ids[]={project_id}`. Each chat is either permanently deleted with `DELETE /v1/compliance/apps/chats/{claude_chat_id}` or moved out of the project from claude.ai. The project delete is then sent again.

## `is_coordinated` is `true`: the new projects experience

Such a project holds remote sessions instead of chats. Here 409 means that a session blocks the delete, for example the session of a thread connected to the owner's computer, and nothing is deleted. A project with more than 5,000 sessions can be refused in the same way.

The other results for this kind of project each point somewhere else:

- **200** confirms that the project is gone.
- **403** means that organization settings refused the delete.
- **A timeout, 429, or 5xx** belongs to partial-delete and retry handling. A 429, or a 503 with no error code, can arrive after some sessions are deleted, and those sessions stay deleted.